**Optional fields under verification**

Optional fields in the Access Transparency transparency log (beta, Claude Compliance API) are covered by tamper detection. Three alterations to a served event make it fail verification: removing an optional field, adding one, or changing its value. The failure occurs whichever leaf, meaning stored log entry, the log holds for that event. One condition applies: the verifier must rebuild a leaf version that has the field. For `user_profile_id`, the version to rebuild is `0x02`, because version `0x01` has no optional field.